`--server-auto-mode-lists <mode>` selects which auto mode classifier rule lists sent by Anthropic's control plane reach sessions on a Claude Code self-hosted runner (v2.1.295 or later; public beta on Team and Enterprise plans).

* `no-allow`, the default, applies `environment` and `soft_deny` and withholds `allow`.
* `all` applies all three lists.
* `none` applies none of them.

The default still leaves room for loosening, since an `environment` entry can make the classifier allow more. The value `none` rules out all loosening from these lists, but it drops the `soft_deny` restrictions too.

```bash
claude self-hosted-runner --server-auto-mode-lists all
```